`client.beta.sessions.events.stream` in the Anthropic Python SDK opens a stream of events from a Claude Managed Agents session (beta). Used as a context manager, it yields `agent.tool_use` events with `ev.name` and `ev.input`, `agent.message` events with text blocks in `ev.content`, and `session.status_idle` with `ev.stop_reason.type`. Break out of the loop on idle.

```python
BETAS = ["managed-agents-2026-04-01"]

with client.beta.sessions.events.stream(session.id, betas=BETAS) as stream:
    for ev in stream:
        if ev.type == "agent.tool_use":
            target = ev.input.get("file_path") or ev.input.get("command") or ""
            print(f"[{ev.name}] {str(target)[:100]}")
        elif ev.type == "agent.message":
            print("".join(b.text for b in ev.content if b.type == "text"), end="")
        elif ev.type == "session.status_idle":
            print(f"\n[idle] stop_reason={ev.stop_reason.type}")
            break
```